# Review Comments: Rollout Plan for a Custom Connector on Claude Enterprise

The plan under review adds an internally hosted remote Model Context Protocol (MCP) server to Claude as a custom connector.

**Plan: "Open inbound ports and allowlist Anthropic's IP addresses."**
That works, but an Enterprise plan has an alternative. An MCP tunnel connects a privately hosted server with no inbound ports opened. Ask the Anthropic account team for access. Tunnels aren't available to HIPAA-ready organizations.

**Plan: "Use one API key, and each member sees only their own data."**
These two goals conflict. Members connect to and enable a connector individually, which normally limits Claude to the tools and data each person can access. A shared credential such as an API key is the exception: it hands its access to everyone who uses the connector.

**Plan: "If we use OAuth, select 'Your own OAuth client' by default."**
Select it only if the server's documentation says that a self-registered client is required. In that case, supply the client ID, add the client secret if the server issued one, and register this redirect URL for the client:

```
https://claude.ai/api/mcp/auth_callback
```

**Plan: "Use file transfers to move reports in and out."**
Remove this item. File transfers, the beta feature for sending files to connected apps and saving files from them, can't be used by Claude with custom connectors.